**My Claude agent's tools update live orders. How do I replay real requests to compare effort levels without touching them?**

Isolate the side effects before the first replay. An effort sweep on the Claude API reruns sample requests at several `output_config.effort` settings, so any tool that mutates real state could execute on each pass. You have two ways to prevent that: point the replay at a scratch environment, or stub the mutating tools so that they change nothing real.

Where neither is possible, sweep only the requests that are safe to replay, and note in your report that the sample was restricted. A sweep is never worth a production mutation, even if the narrower sample tells you less about the order-updating tasks.